**A first checklist when plugin rules misbehave**

Omar has just inherited Claude Code administration at a fintech firm, and a vague ticket arrives: "plugin rules aren't working on my machine." He needs an order of things to check.

For Claude Code plugin policy, set through managed settings, four symptoms come first:

1. The managed file didn't parse. Invalid JSON in `managed-settings.json` makes Claude Code refuse to start with an error naming the file, while one invalid entry in valid JSON leaves the rest of the policy working.
2. The managed source didn't load. Running `/status` in a terminal session should list `Enterprise managed settings`.
3. A marketplace, which is a plugin catalog, is reported as `blocked by enterprise policy`, which traces to an organization setting.
4. A plugin disabled in `~/.claude/settings.json` still loads, because another settings source re-enabled it. `/plugin` and `claude plugin list` show which one.